"It feels snappier" is the only evidence a developer has after adjusting what his car-trouble diagnosis chat shows while Claude thinks. His dashboard for Claude API calls records one number, total request duration, and it has barely moved.

That single number misses what the change was for. Streaming and thinking-display changes on the Claude API are judged by the time until the user first sees anything. Two more timings belong next to it: time to first text, meaning when the answer itself begins, and time to finish. All three matter because a display setting can put something on screen earlier while making the actual answer arrive later, and only the side-by-side view exposes that trade. He should log the three timings before and after the change, then run his eval of answer quality, exactly as he would for any other latency change.